**Memo to organization owners: what the tagging integration needs from you**

Our integration will set project tags, labels such as `cost_code` = `CC-4410`, on claude.ai projects through the Admin API. The feature is in beta and exists for Claude Enterprise organizations like ours. Colleagues who work in a Claude Console organization break down cost by workspace with the Usage and Cost Analytics API instead, so this memo doesn't apply to them.

**For any organization owner.** Please confirm that our organization has access to project tags. Then create the tag key, which is the category we report on, here `cost_code`. Open the tags page (https://claude.ai/admin-settings/tags) under **Organization settings** in claude.ai.

**For the primary owner.** Please create an Enterprise Admin API key in claude.ai, in the organization that holds the projects we'll tag. Include all three scopes below at creation, because a scope can't be added to an Admin API key afterward:

| Scope | Why we need it |
|---|---|
| `read:project_tags` | `GET` requests to the project tag endpoints |
| `write:project_tags` | `POST` requests to the project tag endpoints |
| `read:analytics` | Fetching project IDs from the Analytics API, which we plan to do |

The third scope matters only to teams that get project IDs from the Analytics API.

**What engineering handles.** Each request to these endpoints must carry `ce-project-tags-2026-10-09` in the beta header. We'll upgrade to the latest SDK, which sends that value for us. The `ant` CLI sends it too, and anyone using the CLI needs its latest version.